A data engineer runs a third-party scraper in a sandbox on Windows and wonders what happens if the program simply ignores its proxy settings and dials out directly.

Under Anthropic Sandbox Runtime (srt), whose Windows support is alpha, that direct attempt fails. A connection that the sandboxed process makes itself reaches the internet only through the JS HTTP/SOCKS5 proxies listening in the configured proxy port range (default `60080–60089`). A process that strips its proxy environment and connects directly is blocked at the kernel, by Windows Filtering Platform filters keyed on the `srt-sandbox` account.

The engineer should also know where this fence ends. It blocks the identities it can name and lets everything else through. That leaves two gaps for tokens that a sandboxed process can put on a thread, beside the traffic that system services carry.